A school's IT volunteer has a Python script that assembles the weekly lunch bulletin. She wants Claude to write an intro line and needs to know what to send, what comes back and how many tokens were used.

The Messages API call in the Anthropic Python SDK takes a model, a token cap and a list of messages:

```python
import anthropic

message = anthropic.Anthropic().messages.create(
    model="claude-opus-5-6",
    max_tokens=1024,
    messages=[{"role": "user", "content": "Write one cheerful line about taco day."}],
)
print(message)
```

In a request, `content` can be a string, as here, or an array of blocks. The reply from Claude Opus 5.6 is an object of type `message` with role `assistant`. Its `content` is an array of blocks such as `{"type": "text", "text": "Hello!"}`, its `stop_reason` holds a value such as `end_turn`, and the token counts are in `usage.input_tokens` and `usage.output_tokens`.